**Questions and Answers on the dpa-review Term-by-Term Walk**

*What does the walk cover?*
The dpa-review skill, in the privacy-legal plugin of Anthropic's claude-for-legal repository, has Claude check nine core terms in each Data Processing Agreement (DPA): roles, processing scope, subprocessors, security measures, breach notification, audit rights, international transfers, deletion/return and liability.

*How does it test who does what with the data?*
The controller/processor designation has to match reality, and a mismatched label such as "joint controller" is a common fight. Scope should be confined to documented instructions and defined purposes, without expanders like "and related purposes." A current subprocessor list should be disclosed with a defined change mechanism, where parties argue over blanket approval, veto or notice-only.

*What should audit and transfer clauses contain?*
Audit rights need a method (report vs. on-site), frequency, notice and cost allocation. Transfer clauses should name the transfer mechanism and supplementary measures and refer to a transfer impact assessment.

*What about the end of the contract and the money at stake?*
The skill looks for a post-termination deletion or return timeline, certification and a backup carveout, and it treats "commercially reasonable" deletion as having no clear meaning. Liability is checked for whether it falls within the master services agreement (MSA) cap or stands separately. Uncapped data breach liability is described as existential.

*How can an attorney tell where a citation in the review came from?*
Each one carries a tag that the skill says never to strip or collapse. Tool-retrieved citations keep `[Westlaw]`, `[Commission / regulator site]` or the MCP tool name. Web-search citations remain `[web search — verify]`, and those the user supplied remain `[user provided]`. The skill's reason for tiering is that "a reader who verifies everything verifies nothing."